# Forum answer: "I added `block_binding` to stop a drop and now I get a 400"

> *We run Claude Sonnet 5.5 with `"between_tools"` thinking on the Claude API. Overflow traffic goes through a second, unlinked account. Logs showed `organization_binding_mismatch`, so I added `block_binding` to control it, and every call fails.*

Two separate rules are involved, and the change you made addresses neither.

The 400 comes from the request itself. On Claude Sonnet 5.5, `"between_tools"` (its replacement for `"disabled"`) does not accept `block_binding`. Remove it. You will have no `drop_block` in this mode, so if your code ever edits earlier turns, either make the history append-only or strip the thinking blocks from the edited turn onward. Keep the beta header: on requests that return no error, it still lists blocks that failed the edited-history check as `thinking_mismatch_allowed`.

The original log line concerns your overflow path:

```
{"type": "thinking_dropped", "reason": "organization_binding_mismatch", "path": ...}
```

A `thinking` block from Claude Sonnet 5.5 stays with the account that produced it, or an account linked to it. When your second account replays the block, it is dropped before the model sees it, and the request succeeds. The Claude API and Google Cloud Vertex AI report the entry when the beta header is on. Without the header the same drop happens silently.

Nothing in the history changed, so `prefix_mismatch_behavior` has no effect on this drop in any setting. To keep the reasoning, send the conversation from the producing account or a linked one. If the overflow path never showed this on an earlier model, that is expected, because blocks from models earlier than Claude Sonnet 5.5 are not account-bound.